**I added "Open Claude" to my Lock Screen, and I've been giving it a quick tap like a normal app icon. Is that how it's meant to be launched?**

The gesture to use is tap and hold. After "Open Claude" has been added to one of the two circular slots at the bottom of the Lock Screen, you tap and hold it to open Claude for iOS directly from the Lock Screen.

If you've only just placed it, remember that the setup ends with clicking "Done" in the top right corner. The Lock Screen shortcut for Claude for iOS is available on iOS 18 and above.